The trade-study-report skill in the Claude for Manufacturing plugin tells Claude to name the criterion that a trade-study decision is actually sensitive to. Its reasoning is that the weights of some criteria can move across a wide range without altering the outcome, while one criterion often decides everything. Identifying that criterion is the third of the four questions in the skill's sensitivity analysis.